An agent on Claude Platform may repeat the same chains of small tool calls, each adding its output to the conversation. If such a chain could run as one batch or script, the in-between results can be kept from ever reaching the history. The approach that does this is programmatic tool calling: Claude writes the chain as code, and Anthropic's code execution sandbox runs it.